# Worked example: one Claude Security finding from alert to regression

A team on an Enterprise plan uses the Claude Security beta to monitor its payments service. This example follows a single vulnerability.

**The alert.** Earlier, the team created a webhook under Claude Security settings so that new-finding events are pushed to Slack. Jira or another of the team's own systems could have been the destination. A scan turns up a vulnerability in a request handler, and the event reaches the channel.

**The patch.** Priya opens the finding and clicks "Fix". Claude Code opens to work on that specific vulnerability. If she lacked Claude Code in the cloud, she would copy a prompt into her own Claude Code instead.

**The confirmation.** Her patch lands in the repository. Since the code that the finding points to has changed, Claude re-checks the finding. It sets the status to fixed once that check confirms the fix. Priya could also have marked it fixed by hand in the UI, an option that is always available.

**The regression.** Weeks later, a refactor restores the old handler logic, and a subsequent scan detects the issue again. Marco searches for Priya's original finding and sees that it still says fixed. That is the expected behavior. A returning issue normally shows up as a new open finding, while the earlier one keeps its fixed status unless someone reopens it manually or from the project's chat. Marco works from the new finding and clicks "Fix" on it.